# Incident review: a "Pause" button that let a workflow run expire

**Context.** An internal tool drove a Claude Managed Agents session (beta, header `managed-agents-2026-04-01`) whose agent used dynamic workflows. A workflow is a program that the agent writes to run many agents, and a workflow run is one background execution of that program. The tool's Pause button sent `user.interrupt` without a `session_thread_id`.

**What happened.** An operator pressed Pause, saw the agent's turn stop, and left. The status panel went on labeling the run as running. Later, `workflow_run.status_ended` arrived and showed that the run had ended with `timeout_error`.

**Findings.**

1. The interrupt behaved as designed. Sent with no thread ID, or with the primary thread's ID, it halts the agent's turn and closes no run. Open runs might pause or might carry on, and their events might not reveal which happened.
2. The panel trusted status events too far. It derived state from `workflow_run.created`, `workflow_run.status_running`, `workflow_run.status_idle` and `workflow_run.status_ended`, and progress from `workflow_run.phase_started` and `workflow_run.phase_ended`. Those are the right events, and a run with no status event hasn't started running, but a run paused after an interrupt might still look running.
3. A pause doesn't freeze the clock. The run's lifetime kept passing, so it timed out while paused. The end event is still sent for a run that finishes after an interrupt.
4. The tool had no Resume action, although interrupted runs might wait for a `user.message` that asks the agent to continue them.

**Changes.** The panel now marks open runs as "state uncertain" after an interrupt. A new Resume button sends the continue message. When the session is `idle` with `budget_reached`, Resume raises or removes the budget first. That step restarts runs that the budget paused, except those that the interrupt paused too.